A token limit sized exactly to the JSON a developer expects can prove too tight with Claude API structured outputs. Some generated output may never be returned and yet still count toward the limit. Roughly double the anticipated length is the allowance to make. The sign that the limit was hit is a `stop_reason` of `"max_tokens"`, in which case the output may be incomplete and the request needs a higher value for the `max_tokens` parameter.